A summer intern has been asked to take one published dataset all the way from accession number to a running analysis, and he wants a worked case to follow first.

The GEO/SRA acquisition guide in the nextflow-development skill of Anthropic's bio-research plugin gives one: reanalyzing GSE110004, a yeast RNA-seq study, in four steps. He fetches the study information, downloads interactively and picks option [1] for the paired-end RNA-Seq samples, generates a samplesheet, and runs nf-core/rnaseq against the yeast genome R64-1-1.

```bash
python scripts/sra_geo_fetch.py info GSE110004

python scripts/sra_geo_fetch.py download GSE110004 -o ./fastq -i

python scripts/sra_geo_fetch.py samplesheet GSE110004 \
    --fastq-dir ./fastq \
    -o samplesheet.csv

nextflow run nf-core/rnaseq \
    --input samplesheet.csv \
    --outdir results \
    --genome R64-1-1 \
    -profile docker
```

The fourth step continues with the skill's main SKILL.md workflow.